Priya maintains an inventory system for a chain of bicycle shops. Store managers keep copying stock tables into a chat window so that an AI assistant can answer questions about them, and she wants a proper link between the assistant and the system. She would rather follow a published standard than invent her own integration format.

The Model Context Protocol (MCP) fits this need. MCP is an open standard, created by Anthropic, for AI applications to connect with tools and data sources. Priya's inventory system is such a data source, and Claude is such an application. She builds an MCP server, the program that exposes her system's capabilities as tools, resources, and prompts. The open specification is published at modelcontextprotocol.io, and SDKs are available for TypeScript and Python.